Custom skills, Claude Docs and connected apps are not carried over when a personal Claude account is moved to a Team or Enterprise organization, and these are only examples, not a full list. Since the personal account closes and is deleted after the move, it is worth reviewing the Help Center article "Move your personal Claude account to a Team or Enterprise organization" before choosing. These limits apply even to the option that does transfer content, which is labeled "Bring what you can."